Asked what could go wrong with a support assistant, a risk analyst writes down "AI hallucination". The lawyer reviewing it points out that nobody can act on that line.

Section 8, Risks and mitigations, of the default template in the aia-generation skill (ai-governance-legal plugin, repository anthropics/claude-for-legal) requires each risk to be tied to the specific design, and it names "AI hallucination" as the generic wording to avoid. The table has these columns:

```markdown
| # | Risk | Likelihood | Impact | Mitigation | Status | Owner |
```

Likelihood and impact are rated L/M/H. The mitigation is a specific control, the status is Done, Planned or Gap, and each row has a named owner. A residual-risk assessment follows the table. The skill's better version of the analyst's entry says the model may generate plausible but incorrect legal citations and support agents have no current verification step before sending to customers.